**Q: Claude Code says my command "was not run" because of an invisible character, but I've stared at it and it looks completely normal. What's it talking about?**

The characters it means can't be seen on screen, so the command looks fine. Claude Code does not run a command that contains U+FEFF, the byte order mark, or U+180E, the Mongolian vowel separator. The message reads:

```
command contains the invisible character U+FEFF (byte order mark) or U+180E (Mongolian vowel separator), and was not run
```

The words `was not run` are literal: Claude Code declined to execute the command. Either of the two characters is enough to trigger the refusal, so the command needs to be free of both.